A Google Sheets add-in session and a Claude for Microsoft 365 session carry different status when retrieved from Anthropic: the first is beta coverage and the second is stable. Beta also applies to the Google Docs and Google Slides add-ins, Claude Science, Claude in Chrome, Claude Tag, and the new projects experience. Cowork and Claude Code join Claude for Microsoft 365 on the stable side. These labels describe the local and remote session endpoints of the Compliance API.